Averages look healthy for the newest version of a bus-timetable chatbot on the Claude API, but the developer remembers a string of failures scrolling past during the eval. He is about to write a script that strips the broken attempts out before trusting the numbers.

The hillclimb report already keeps them apart. Failed attempts logged in `errors.jsonl`, along with rows marked `status:truncated`, are never part of a variant's means. In the hillclimb/v2 `state.json` they are counted on the `Variant` (the version being tested) instead:

```ts
errors?: { total: number, by_class: { [cls]: number }, truncated: number },
```

`by_class` maps each error class to how many times it occurred. In `report.html` the tally appears as a "WARNING N not scored" badge. A good mean beside that badge describes only the attempts that were scored, so he should read both together.